A Claude scheduled task is a saved prompt that runs automatically with the same access as any other task, so whatever it produces lands in the organization's real tools. Anthropic advises checking the first run the way one would check a new hire's first report. For a weekday pipeline digest posted to a team channel, that means opening the channel and confirming that the digest is there, covers yesterday's changes, and reads the way the team expects. A task that runs on time but posts the wrong summary is one the team will quietly stop trusting.